Playbook positions captured by the cold-start interview of the commercial-legal plugin, in Anthropic's claude-for-legal repository, feed two commands: `/review` and `/review-proposals`. The review skills diff contracts against these positions. The playbook-monitor surfaces proposals when the team's practice drifts from the position it stated. The interview explains both uses to the user at the point where it asks for an existing playbook.